**Am I right that the Zoom scope for listing webinar registration questions is plural but the one for updating them is singular? It looks like a typo.**

You read it correctly. The Zoom plugin's granular scopes reference, in Anthropic's knowledge-work-plugins repository, lists `webinar:read:list_registration_questions` for "List registration questions" and `webinar:update:registration_question`, with no final "s", for "Update registration questions".

Two more registration endpoints sit alongside them. Updating a registrant's status uses `webinar:update:registrant_status`, and "Perform batch registration" uses `webinar:write:batch_registrants`. Every one of these four scopes also appears with an `:admin` and a `:master` suffix, for example `webinar:write:batch_registrants:admin` and `webinar:write:batch_registrants:master`.